**Troubleshooting: Claude Code's spell checking underlines nothing**

*Symptom.* You set `"spellcheck": { "enabled": true }` in `~/.claude/settings.json`, typed a misspelled word and a space at the Claude Code prompt, and no underline appeared.

*Background.* Claude Code depends on an external checker program (aspell, hunspell or ispell). When it can't keep that program running, nothing gets marked. Three situations lead there:

| Cause | What Claude Code does |
| :- | :- |
| No checker is installed, or the program named in the `checker` field is missing | Underlines nothing |
| The checker fails twice in a row, at startup or mid-session | Restarts it after failure one, stops checking after failure two |
| The checker needs more than 15 seconds to answer, three times | Leaves the pending words unmarked each time, stops checking after the third |

In the last two cases, checking stays off until you restart Claude Code.

*Diagnosis.* Keep spell checking on, launch in debug mode, and type a word:

```bash
claude --debug
```

Open `~/.claude/debug/<session-id>.txt` and find the lines tagged `[spellcheck]`. One of them names the program that Claude Code started, or lists the programs it searched for without success. The lines after it give the reason checking stopped.

*If the log shows a missing-dictionary error.* The checker has no dictionary that matches your `language` value. When `language` is unset, the same error means the checker lacks a default dictionary. Either install a dictionary, or change `language` to one you already have.